`Base64PdfSource` and `UrlPdfSource` are the two PDF source types that `DocumentBlockParam.builder()` accepts through `.source(...)` in the Claude Java SDK. The first carries the PDF as a base64 string set with `.data(...)`. The second points at the file with `.url(...)`. Either way, the result is a document block for Claude API input, and `.title(...)` may be added to it but isn't required.

```java
DocumentBlockParam doc = DocumentBlockParam.builder()
    .source(Base64PdfSource.builder().data(base64String).build())
    // or .source(UrlPdfSource.builder().url("https://...").build())
    .title("My Document")
    .build();
```